A file written to a user's laptop by a project session stays there after the project is deleted, and the same holds for a file left on a self-hosted runner. Any artifact that one of the sessions published also outlasts the project. These items are outside what a Claude Enterprise organization removes when it deletes a project in claude.ai's new projects experience by calling Delete project in the Compliance API.